A startup CTO wants an AI first responder in the chat room where her team handles broken builds, and she needs to know who must do what. Sachin Malhotra's August 18, 2026 article lists the steps for a Claude on-call agent like Anthropic's. The company needs a Claude Team or Claude Enterprise plan. The organization owner adds Claude to the on-call Slack channel via Claude Tag. That owner also helps connect Claude in the channel to the appropriate connectors and GitHub repo, and sets up Claude Code Remote. The team then adds Claude to its incident channel and instructs it to monitor for incidents and immediately triage. Malhotra said his team's setup took hours, not days, and a generalized on-call setup kit is available in GitHub.